**Lead and helpers share one loop**

A time-aware agent team needs no separate code paths for leads and helpers. Start from the usual Messages API cycle (a model turn, its tool calls, the tool results sent back), execute each turn's tool calls concurrently, and add two things: an elapsed-time line from the team clock ahead of each request, and delivery of a finished helper's final text into the lead's inbox. The Claude Cookbook's Python recipe on multi-agent latency pressure and budgets packages this as one coroutine, `run_agent`, used for every agent.